**Setting an API-side token budget from the Python Agent SDK**

A token budget that lives on the API side travels in the request as `output_config.task_budget` and comes with the beta header `task-budgets-2026-03-13`. From the Python Agent SDK, an app sets it by passing a dictionary with an integer under the `"total"` key to the `task_budget` option of `ClaudeAgentOptions`. It differs from `max_budget_usd`, which stops a query based on a client-side cost estimate in USD.

```python
async for message in query(
    prompt="Refactor the parser",
    options=ClaudeAgentOptions(task_budget={"total": 50000}),
):
    print(message)
```